**Q: Java SDK, Managed Agents: which class describes a GitHub repo, and what fields do I set?**

Use `BetaManagedAgentsGitHubRepositoryResourceParams`, from the package `com.anthropic.models.beta.sessions`. It describes a GitHub repository as a session resource, meaning something mounted into a Claude Managed Agents session. Its builder takes `.url(...)` for the repository address, `.mountPath(...)` for where the repository is mounted, and `.authorizationToken(...)` for the GitHub token:

```java
import com.anthropic.models.beta.sessions.BetaManagedAgentsGitHubRepositoryResourceParams;

var repo = BetaManagedAgentsGitHubRepositoryResourceParams.builder()
    .url("https://github.com/org/repo")
    .mountPath("/workspace/repo")
    .authorizationToken("ghp_your_github_token")
    .build();
```

Pass the built object to `.addResource(...)` on `SessionCreateParams.builder()` when you create the session with the beta call `client.beta().sessions().create(...)`. The token in the snippet is a placeholder for your own GitHub token.